# Decision Guide: Model, Resolution and Aspect Ratio for a QuickDesign Image Edit

The QuickDesign skill, in the `quickdesign` plugin of anthropics/claude-plugins-community, gives rules for setting up an edit with Nano Banana 2 (`nano-banana-2`).

**1. Does the job suit Nano Banana 2?** The skill recommends it for angle changes, for state changes such as removing glasses, for white-background product shots, lifestyle composites and brand-kit-styled images, and for an avatar wearing or holding a product that must be reproduced faithfully.

**2. Should `seedream-v4.5` be used instead?** Two conditions must both hold. The user is on a tight budget, and the edit is a simple identity-pin with no need for fine-print or brand-text fidelity. According to the skill, Nano Banana 2 is better with brand text and slightly more expensive.

**3. Which resolution?** Cost is `2 (base) × multiplier × num`, where `num` is the number of images.

| Resolution | Multiplier |
|---|---|
| `0.5K` | 1.5× |
| `1K` | 2× |
| `2K` (default) | 3× |
| `4K` | 4× |

Talking-head, selfie and lifestyle edits should default to `2K`. The skill reserves `4K` for one case: a video that integrates a product with fine detail, such as engraving, label text or stitching, where pixel fidelity matters in the later render by the Seedance video model.

**4. Which aspect ratio?** The options are `1:1`, `9:16`, `16:9` and `4:5`. The choice should match the aspect of the video that the image will feed.

Two commands return live figures:

```bash
quickdesign cost nano-banana-2 -r 2K --num 1
quickdesign image models | jq '.data[] | select(.slug=="nano-banana-2")'
```